A furniture-restoration marketplace is debating how far to shut down automated review of its agents. One engineer only wants the checks to stop, while another wants the feature off on the server as well.

Risk detection in self-hosted Claude Managed Agents can be turned off at both levels. To stop the checks, open the **Risk detection** page in the console, click **More actions**, and then click **Turn off risk detection**.

To turn off the feature on the server too, set `serve: false` under `risk_detection` in the settings file and apply the change:

```
risk_detection:
  serve: false
```

Before that server-level step, resume any paused agents that should run again, because the console can't resume them afterward. On Docker Compose, a `CMA_RISK_DETECTION__SERVE` line in `.env` overrides the settings file, so delete that line and follow the Docker Compose restart step.